**What do I do with an attestation `action` I don't recognize, and with this cowork control ID?**

*My daily comparison of stored Compliance API activities against the Security posture endpoint hit two oddities: an unfamiliar `action`, and events for `mdm_cowork_required_organization`.*

Both get handled before you compare anything. The check works with five actions: `attested`, `changed`, `renewed`, `cleared`, and `lapsed`. A stored attestation activity with any other `action` stays out of the entire check. Flag each new `action` value for review a single time, not on every run.

As for the control ID, count any stored activity that names `mdm_cowork_required_organization` as an activity for `mdm_chat_required_organization`, and group it under that control.